`python-data-analysis` is a typical environment created with the Claude API's beta Create Environment endpoint, `POST https://api.anthropic.com/v1/environments`. The body defines a `cloud` environment with `limited` networking, lists `api.example.com` as a domain the container can reach, and installs `pandas` and `numpy` through `pip`. Because packages are specified under a `limited` policy, `allow_package_managers` must be `true`.

```json
{
  "name": "python-data-analysis",
  "config": {
    "type": "cloud",
    "networking": {
      "type": "limited",
      "allow_package_managers": true,
      "allowed_hosts": ["api.example.com"]
    },
    "packages": {"pip": ["pandas", "numpy"]}
  }
}
```